**Briefing for a fundraising team: tasks and tool names in the DocSend connector for Claude**

Fundraising is one of the workflows named in the Claude marketplace listing for the Dropbox DocSend connector. The listing says the connector supports four fundraising tasks:

- sharing pitch decks and fundraising materials
- tracking investor engagement
- identifying interested investors
- preparing personalized follow-ups

Tools are the named operations that the connector offers to Claude, and many of their names refer to a DocSend Space. The listing publishes the names without describing them, so the two groups here are sorted by name.

**Content tools**

```
upload_file_to_space
request_space_upload
move_space_content
rename_space_content
read_document
list_space_content
```

These six concern the material itself. Two have names about uploads, two about moving or renaming content, one about reading a document, and one about listing a Space's content.

**Listing, permission, engagement and contact tools**

```
list_spaces
list_space_events
list_visits
list_space_permissions
set_space_permission_visibility
search_contacts
```

In this second group, `list_space_events` and `list_visits` have the names closest to the task of tracking investor engagement. Permissions appear in both `list_space_permissions` and `set_space_permission_visibility`. The tool `search_contacts` is the only one that refers to contacts, and `list_spaces` is named for listing the Spaces themselves.